During code review, Dev notices that his teammate wrapped every coded field in the same nested structure, including the field that says whether a visit was outpatient or inpatient. He wonders whether one shape really fits all of them.

It does not. The fhir-developer skill in Anthropic's Claude for Healthcare plugin separates two FHIR R4 data types. A Coding is direct: one object with `system` and `code`. `Encounter.class` uses it:

```json
{"system": "http://terminology.hl7.org/CodeSystem/v3-ActCode", "code": "AMB"}
```

A CodeableConcept is wrapped: a `coding` array with a `text` label. `Observation.code` and `Condition.code` use it:

```json
{"coding": [{"system": "http://loinc.org", "code": "8480-6"}], "text": "Systolic BP"}
```

The skill lists using a CodeableConcept for `Encounter.class` among its common mistakes. Dev asks his teammate to remove the wrapper from `class` and keep it on the Observation and Condition codes.